Anyone who has moved through folders in a shell already knows how Claude gets at its packaged instructions, scripts and reference files on Claude Platform. Claude uses those same bash commands. It can do so because it works in a code execution environment with filesystem access, bash and code execution, and because the packages are directories on a virtual machine. Those directories are Agent Skills.